Step 1 of the Field monitor instructions in Claude Managed Agents is the search. The agent is given a topic and a lookback window, the span of recent time to cover, which defaults to 7 days. It then looks for posts inside that window that match the topic. The places it is told to search are arXiv, Hacker News, lobste.rs and high-signal blogs: OpenAI, Anthropic, DeepMind and the well-known substacks.